**Q: stdio server, `protocolEra` set to `modern` in the MCP Inspector. How does cancel work?**

With `notifications/cancelled`. Over stdio, the Inspector sends that notification to stop an in-flight tool call, and pinning the connection to the 2026-07-28 revision does not change it.

The newer mechanism you may have read about, in which the client closes the request's own SSE response stream, applies only when two conditions hold together: the connection is modern and the transport is Streamable HTTP. The three cases are:

| Connection | Cancellation signal |
| - | - |
| Legacy (before 2026-07-28) | `notifications/cancelled` |
| Modern over Streamable HTTP | Closing that request's SSE response stream |
| stdio, either era | `notifications/cancelled` |